`anthropic-java-core` is the dependency to choose when the Anthropic Java SDK should run on a completely custom HTTP client. It holds the core SDK logic, does not depend on OkHttp, and replaces `anthropic-java` in the build. With it in place, the developer writes a class implementing the `HttpClient` interface, then uses that class to construct `AnthropicClientImpl` or `AnthropicClientAsyncImpl` for calls to the Claude API.